Skill usage in a Claude Enterprise organization can be scoped by product surface, RBAC group, sharing status, skill name or member. In the Claude API, those five choices are written `product`, `rbac_group_id`, `share_status`, `skill_name` and `user_id`, and naming any other dimension gets a 400 response. They are the dimensions accepted in `dimension:value` entries of the `filter[]` query parameter on the beta endpoint `GET /v1/organizations/analytics/skills`, which is called with a key holding the `read:analytics` scope.